Raw text becomes a titled document for the Claude API in two C# assignments. On a `DocumentBlockParam`, the label goes in `Title`, for example `"My Document"`. The body goes in `Source`, and the text is passed inside the parentheses of the constructor call. The SDK class that accepts the string this way is `PlainTextSource`.

```csharp
string body = "The grass is green. The sky is blue.";

var document = new DocumentBlockParam
{
    Title = "My Document",
    Source = new PlainTextSource(body),
};
```